**Decision guide: which Claude Managed Agents migration are you doing?**

Two different jobs go by the name migration in Claude Managed Agents (beta, header `managed-agents-2026-04-01`). On Amazon Bedrock, parts of this guidance don't apply as written.

**Is your agent still a hand-written Messages API loop or a Claude Agent SDK app?** Then you are moving platforms. Set up an environment with the required networking and runtimes, and put the system prompt and tools in an agent definition. The loop gives way to a session, started with `POST /v1/sessions` and followed through `GET /v1/sessions/{session_id}/events/stream`. In the Python SDK those calls are `client.beta.sessions.create()` and `client.beta.sessions.events.stream()`.

**Does the agent already run on Managed Agents, with a newer Claude model available?** Then you edit `model` on the agent definition, and it applies from the next session you create, except in certain cases that stay on the old model. Leave `max_tokens`, `thinking` and conversation history alone, because Managed Agents handles them. Three questions shape the change:

- *Does the agent have model settings?* Retrieve it to find out. The update replaces `model` as a whole, so `effort`, `speed` and `inference_geo` reset unless you send them again.
- *Do users watch progress updates?* With Claude Opus 5.5 and some other models, longer text between tool calls might come through as a textless `agent.thinking` event instead of `agent.message`. Ask the agent for one short sentence per update.
- *Is the new model better for your tasks?* Draft system prompt, skill and message changes from its prompting guide, load them on a copy of the agent with your chosen settings and advisor (a second model the agent consults), and compare both agents on results, cost and latency.